**Retrospective: an overnight Claude API latency search with nobody watching**

Late on a Friday, Tomás asked for a measured latency search on his team's product-description generator, which calls the Claude API. Such a search weighs many possible speed-ups against each other on the project's eval. He named an amount to spend on testing, said not to wait for him, and logged off. That counted as agreeing the plan, so the plan went at the top of the report and the work began. Two things in Monday's report surprised him.

*Some speed-ups had a price but no measurement.* Levers are the changes a search can try, and paid levers are the ones that add cost. Tomás had assumed his figure opened them up. His figure was the budget for measuring, the dollars and time spent on running the tests. The cost limit per task is a different amount, and approving the first does not set the second. Because he had named no limit and had not said he wanted speed at any price, the paid levers were priced, described and marked "not tried: above your cost limit". The exception was pairings that could stay within the limit, which were measured.

*The plan had shrunk.* Partway through, the plan outgrew what he had approved. Outgrowing the approval is the only reason to take a plan back, and the request then shows what fits and what would be left out. Nobody was there to answer, so the plan was cut to fit and the report said so.

*For next time.* Tomás will give both amounts at the start. He also now knows that a measuring budget can fund either the whole plan or a smaller one that states what it leaves out, so he can pick the omissions himself.